**Changing `system`, `tools` or model after compaction**

A compaction block from the Claude API (beta, `compact-2026-09-04`) is accepted on a later request that uses another `system`, other `tools`, or another model that supports on-demand compaction. The change can, however, invalidate kept thinking, the thinking blocks in turns after the block, on preserved-thinking models such as claude-sonnet-5-5. To change `system` or `tools` without invalidating any, compact the whole conversation first so that no turns are kept. Make the change on the next request.